**The `tool_result` for `wait` is never a running result**

The `tool_result` that answers a `wait` call in async tools (Claude Messages API) is an ordinary one, and it can't be a running result, meaning a block with `status: "running"`. It goes in the next `user` message. Any late results, which are follow-up results for earlier calls, go in that same message. Here `toolu_02` is the wait call and `toolu_01` is the earlier call:

```json
[
  { "type": "tool_result", "tool_use_id": "toolu_02", "content": "A result arrived." },
  { "type": "tool_result", "tool_use_id": "toolu_01", "content": "Job run_88: 1 test failed." }
]
```